**Getting an organization's email list out of Claude for Government**

To collect the addresses of an organization's members, for example to paste them into Outlook, an organization owner or tenant admin in Claude for Government can copy them from a dedicated page. Deactivated people are left out of the list. Semicolons are offered as the separator for Outlook, with commas as the other format. That page opens from the Users page through the **Copy user email addresses** button, introduced in release 2026.09.22.1.